**Q: If the request itself goes through the Claude Messages API, surely Enterprise Frontier Safeguards protects every piece of it?**

Not every piece. In a workspace configured for Enterprise Frontier Safeguards (EFS, in beta), Anthropic doesn't retain the prompts and responses of Messages API requests, and that holds for any model you call. The boundary is data that a Claude Platform feature stores for its own use. EFS doesn't cover that data, even when the feature runs inside a Messages API request.

Examples of feature-stored data outside EFS:

- code execution containers
- Files API uploads
- Batch API results
- Claude Managed Agents sessions

For each of those features, check its own data retention terms separately.